**Decision guide: reviewing, correcting or scheduling a Tumblr post**

Tumblr Posts Skills - Automations.app can be added to Claude from the marketplace on claude.com. By its listing's count it holds 14 Agent Skills, which cover the writing, formatting, tagging, planning and reviewing of Tumblr posts, media, reblogs, community discussions and queue-ready editorial calendars. The questions below point to three of those skills.

**Does the post need a check for accessibility or labeling?**
Choose `tumblr-accessibility-review`. Its scope includes media as well as text. The listing names five things that it looks at: accessible structure, alt text, transcripts, contextual tags, and any mature-content labels that apply.

**Does something need to be fixed or clarified in public?**
Choose `tumblr-correction-review`. It drafts accurate corrections, clarification posts and community notices for Tumblr. Per the listing, those drafts carry transparent attribution, dates and next actions.

**Is the open question when posts should go out?**
Choose `tumblr-editorial-calendar`. The listing gives it three duties: planning a Tumblr publishing calendar that is achievable, telling regular queue slots apart from fixed-time scheduling, and preserving draft states.

**Two skills have "review" in the name. Which one applies?**
The listing uses a different verb for each. The accessibility skill reviews text and media, so it suits material that is already written or made. The correction skill drafts, so it suits a case where a new correction, clarification or notice has to be written. A missing transcript is a matter for `tumblr-accessibility-review`, and a wrong statement that calls for a dated, attributed fix is a matter for `tumblr-correction-review`.